Claude Managed Agents controls spend with session budgets, and task budgets are unavailable there. A task budget is the beta, advisory token total for an agentic loop that a Messages API request sets in `output_config.task_budget`, along with the `task-budgets-2026-03-13` header, on select models. A developer building on Managed Agents should leave that setting out of the design and use a session budget to cap what the agent spends.